**Why a saved effort level may not carry over to Opus 5.5**

Someone who saved an effort level in Claude Code long ago may find Opus 5.5 running at its own default instead. This was intended as of September 22, 2026: newly released models ignore a level stored before effort became per-model, and they keep their default until one is chosen. That release, 2.1.280, also let chosen levels win on Fable 5, Opus 4.8 and Opus 4.7. Their launch defaults had overridden a per-model level, an `effortLevel` from project, managed or `--settings` settings, and the command when used in `-p` or the Agent SDK. The command for picking a level is `/effort`.